A product manager has been talking with Claude in a long Slack thread about a pricing page redesign. The thread has become crowded, and he wants to carry that same discussion on in a fresh thread. A colleague suggests asking Claude to "open a thread per task", as she did last week with a list of bugs.

Those are two different needs in Claude Tag. To continue one existing discussion in a new Slack thread, the product manager should use the `!fork` command. Asking Claude to open one thread per task fits his colleague's case, where several independent tasks each get a top-level message in the channel and their own session, so they run at the same time. He has a single ongoing conversation to continue rather than a list to split, so `!fork` is the right choice.